Sofia administers a shared development server where Claude Code is already natively installed. A TypeScript developer on her team asks whether his new agent project will pick up that copy, and how he could make it do so.

The TypeScript Claude Agent SDK, `@anthropic-ai/claude-agent-sdk`, looks for the Claude Code CLI in two places: its bundled platform package and the path set in the `pathToClaudeCodeExecutable` option. To use the server's native install, the developer sets `pathToClaudeCodeExecutable` to that executable. With no custom path, the SDK finds a CLI on its own and prefers the bundled copy.

The error text shows which place failed. `Native CLI binary for <platform>-<arch> not found` means the bundled package is missing, while `Claude Code native binary not found at <path>` means the file at the resolved path is missing or inaccessible.